**I've been contributing notebooks to various repos for years. Reading the claude-cookbooks `review-issue` command, I took it that a declined proposal is final. Is that so?**

No, the template leaves room for a second look. The `review-issue` command in Anthropic's claude-cookbooks repository has Claude draft replies to GitHub issues, and its example Proposal Decline Response first thanks the contributor and gives the reason for declining: "While the concept is interesting, we focus our cookbooks on demonstrating Claude's native API capabilities directly."

It then lists questions covering which Claude API features are showcased, how the idea differs from existing documentation, and whether users can run it self-contained. After them comes a conditional offer: "If you can reframe the proposal around these questions, we'd be happy to reconsider." Reconsideration depends on the contributor doing that reframing.